# Decision guide: filling in a Safety Case response

A Safety Case is a set of flagged messages that Anthropic asks your organization to investigate. Through the beta Safety Cases API, you answer with up to three fields. These questions decide what goes in each.

**Did the Safety Case as a whole involve a violation?** Put the answer in `determination`, which every response needs. Only two values exist: `violation` and `no_violation`.

**If it was a violation, which categories did you confirm?** List them in `policy_categories`, at least one and no more than four. `cyber` is an example. Should no category fit what you found, send `other`. The field is mandatory alongside `violation`.

**If it was not a violation, what goes in the category list?** Nothing. Either omit `policy_categories` or pass an empty list. The values `benign` and `undetermined` are rejected with a 400 error, so neither works as a way to say "nothing found" or "not sure."

**Do individual messages deserve different judgments?** Add `verdicts`, the one optional field. It is a list, and each entry holds three things:

- `item_id`, the message being judged
- `determination`, the finding for that message
- `policy_category`, a category or `null`

An entry whose determination is `no_violation` always has a `null` category. Note the naming: the case-level field is the plural `policy_categories`, while each verdict uses the singular `policy_category`.

**Is the investigation really finished?** If not, hold the request until it is, within the response window. Sending it closes the Safety Case, and the answer stands as sent.